**OAuth 2.0 client credentials with a secret reference**

An OAuth 2.0 client credentials credential can use a secret reference (`secret:<id>`, resolved by Claude Code's self-hosted Agent Proxy) for its client secret or private key, with two limits. If the credential also has additional headers, the claude.ai form doesn't save it. If it has a resource or additional parameters, the form saves it, but every request that uses the credential is refused.